**Experiment plan: testing lower effort for a report-drafting service on Claude Fable 5**

*Question.* The service drafts written deliverables with Claude Fable 5 on Claude Platform at the model's default effort. Effort is the level, chosen per request, that trades cost for intelligence. This plan tests whether `medium` or `low` can replace the default.

*Prior evidence.* The closest published benchmark is GDPval (OpenAI, 2025, "GDPval: Evaluating AI Model Performance on Real-World Economically Valuable Tasks"), which grades knowledge-work deliverables against task rubrics. Anthropic measured Claude Fable 5 on GDPval and on three other benchmarks: WideSearch, DeepWideSearch and BrowseComp. Its "Optimizing for cost and intelligence" guide reports these results across the four:

| Setting | Accuracy | Cost |
| --- | --- | --- |
| Default | No measurable gain over `medium` | Baseline |
| `medium` | Matched the default | About 70% to 87% of the default |
| `low` | 1 to 3 points lower | A third to a half off per task |

*Why a local test is needed.* Many benchmarks in that guide are public, and models might have seen their tasks in training. Anthropic offers the comparisons as guidance and asks developers to confirm them on their own tasks.

*Method.*
1. Collect past drafting requests from the service, and write a rubric for each one.
2. Run every request on Claude Fable 5 at the default, at `medium` and at `low`.
3. Record the rubric score and the cost per task for each setting.

*Decision rule.* Adopt `medium` if its scores match the default's. Adopt `low` only if the product owner accepts the drop in score that the test shows in exchange for the larger saving.